**How a Claude request lowers or raises effort partway through**

To move a running Claude API conversation to another effort level, a developer doesn't edit the effort value at the top of the request. The new level goes into `output_config.effort` on an extra entry in `messages`, one whose `role` is `"system"` and whose `content` is empty. The request must also opt in with the `mid-conversation-output-config-2026-07-01` beta header. An empty system message, that header and an untouched top-level value together make a per-message effort change, a beta capability of select Claude models.